# Handoff memo: matching Compliance API names to what they report

To the colleague taking over our settings report: the report reads `GET /v1/compliance/organizations/{organization_id}/settings` from the Compliance API. These booleans caused the most questions, so here is what each one means. Match on the name, because admin labels can change.

**Feedback and support.** "Rate chats" is `claude_ai_feedback_collection_enabled`; true lets members rate Claude's responses and share the feedback with Anthropic. `claude_ai_ccr_support_sharing_enabled` shows whether the Anthropic support access setting for Claude Code sessions is on.

**Metrics and retention.** "Claude Code analytics" is `claude_code_metrics_logging_enabled`, which shows whether Claude Code sends usage metrics for the organization's analytics. `claude_enterprise_claude_code_zero_data_retention_enabled` shows whether zero data retention applies to Claude Code. It is reported for Claude Enterprise organizations and describes the organization level only.

**Managed settings.** When `claude_code_managed_settings_group_based` is true, groups of members have their own Claude Code managed settings, so do not describe the organization as having one shared configuration.

**Remote use.** "Remote Control" is `claude_code_remote_control_enabled`. It shows whether a member can pick up a Claude Code session that runs on their computer from claude.ai or the Claude mobile app. "Require trusted devices" is `claude_code_trusted_devices_required`, and true there imposes a step: members verify every new device before it can connect remotely to Claude on their computer.

All of these values are the enforced state after policies apply, which may differ from what the admin console shows as configured.